On a shared Linux server, a geneticist has bubblewrap, a sandbox dependency, installed through conda. Still, `claude-science serve` stops with `Sandbox unavailable:` and says `bwrap was found on PATH at` her conda path.

That wording, like `bwrap not found in` followed by a list of folders, means bubblewrap isn't in a system folder. In version 0.1.71 and later, the Claude Science desktop app (now closed; Claude Science is in Claude) runs bubblewrap and socat only from the system folders the message lists or from an approved copy, and doesn't search PATH. With administrator access, install both:

```bash
# Ubuntu or Debian
sudo apt-get update && sudo apt-get install -y curl bubblewrap socat
# Fedora or RHEL
sudo dnf install -y curl bubblewrap socat
# Arch
sudo pacman -S curl bubblewrap socat
```

Lacking that access, she approves her own copy with the `claude-science sandbox approve` command that the message prints.